**I set a variable in my settings `env` and Claude Code ignores it. How do I find out why?**

Look in the debug logs. One reason a settings `env` variable gets ignored is that the session's launch environment, the environment Claude Code was started in, already sets the same variable. Claude Code 2.1.281 (September 23, 2026) improved the debug logs to name the settings `env` variables that were ignored for that reason.

If your variable's name appears there, the conflict is with the environment that launched the session, so check where that environment defines it. This logging arrived in 2.1.281; run `claude --version` to confirm that your install has it before you rely on the log.